Camille archives the overall score from each nightly test of her Claude Code plugin. So that old scores still make sense months later, she has also been copying the checks and failure notes into a separate log by hand.

Keeping the whole JSON result from `claude plugin eval` (Claude Code v2.1.269 or later) covers that need. The result is saved as `aggregate-result.json`, and `--json` outputs the same document. A gating script usually reads only a few of its fields, such as `aggregates.overallScore` or `partial`, but the document holds more than those.

It also carries the suite configuration, every grader definition, and per-run grader results with their explanations and evidence. A grader is a pass/fail check on what Claude produced. By archiving the full file, Camille keeps how the suite was set up, what each check looked for, and why each one passed or failed.